Most common Zoom environment variables, such as `ZOOM_CLIENT_ID` and `ZOOM_SDK_KEY`, hold values found in Zoom Marketplace. The Zoom plugin's environment variables hub, a cross-product `.env` map in the anthropics/knowledge-work-plugins repository, notes one case in which neither Zoom OAuth credentials nor Marketplace credentials are required. That case is the core diagnostics of the Zoom Probe SDK.